# How to download one version of a Code Artifact with curl

The Compliance API on Claude Platform has an endpoint called Download Code Artifact Version Content, which streams one version of an Artifact as the response body. Its route is `GET /v1/compliance/apps/code/artifacts/{artifact_id}/versions/{version_id}`, and both placeholders are path parameters of type string.

**Step 1: Get the Artifact ID.** This value fills `artifact_id`. It is a tagged ID, and a typical one looks like `cart_abc123`. Store it in a shell variable named `ARTIFACT_ID`.

**Step 2: Pick the version.** Look at the Artifact's `versions` list and copy the identifier of the version you want. The identifier is opaque, so pass it as `version_id` exactly as it appears and do not try to interpret it or build one yourself. Store it in `VERSION_ID`. Older versions are dropped as new ones are published, and a version that is no longer kept returns `404`. When that happens, list the Artifact's versions again.

**Step 3: Send the request.** Put your Compliance API key in `ANTHROPIC_COMPLIANCE_API_KEY` and run this command:

```bash
curl https://api.anthropic.com/v1/compliance/apps/code/artifacts/$ARTIFACT_ID/versions/$VERSION_ID \
    -H 'anthropic-version: 2026-10-21' \
    -H "Authorization: Bearer $ANTHROPIC_COMPLIANCE_API_KEY"
```

The key travels as a Bearer token in the `Authorization` header, and the `anthropic-version` header carries `2026-10-21`.

**Step 4: Confirm that the transfer finished.** The body arrives in chunks with no `Content-Length`. An error after the download has started stops the body early, with the `200` status already sent. Treat a transfer that aborts before its last chunk as failed, and check the body against the `Content-MD5` response header when that header is present.